**Subagent (Claude API pattern)**

A subagent on the Claude API is a nested messages loop with its own context. It makes its own tool calls, absorbs the bulky tool results those calls return, and hands a single line back to the orchestrator, meaning the parent agent loop. Because only that line crosses over, the large data never enters the orchestrator's context. In the Claude Cookbook's insurance claims agent, a subagent handles the precedents lookup and takes in the claims ledger on the orchestrator's behalf.